Tomás works on a recruiting platform whose backend is a Node.js server built with Express. Interviews take place in an embedded Zoom frame served across domains, and his team wants gallery view for panel interviews. He needs his server to send the right headers without editing every route.

The Zoom plugin, a partner-built Claude plugin in Anthropic's knowledge-work-plugins repository, handles this in its "Web SDK Embedding" guide with Express middleware:

```javascript
app.use((req, res, next) => {
  res.setHeader('Cross-Origin-Opener-Policy', 'same-origin');
  res.setHeader('Cross-Origin-Embedder-Policy', 'require-corp');
  next();
});
```

The function sets COOP (`Cross-Origin-Opener-Policy`) and COEP (`Cross-Origin-Embedder-Policy`) on the response and then calls `next()`. The guide requires both headers for cross-origin embedding with SharedArrayBuffer, which it says gallery view, virtual backgrounds and 720p sending all need.